A drop from roughly 741 tokens to roughly 449, or 39%, was the result of summarizing one small synthetic conversation through the Claude API. The conversation covered six organisms (C. elegans, Drosophila, mouse, killifish, yeast and naked mole-rat) and ended with a question about tradeoffs. The summary that replaced it included a table of key facts and a statement of the core tradeoff. Those figures describe a single run on a short input. They were printed by the hand-built compaction demo, built around the Python function `demo_compact`, that the Claude Cookbook published on March 20, 2026.